**How an automatic security control earns a `passed` rating**

An automatic control in the Claude Compliance API security posture results can be rated `passed` for four different reasons, and the `status` field tells them apart. A setting that meets the recommendation reports `passed`. One that is equal to the recommendation reports `matches_profile`, and one that is stricter reports `exceeds_baseline`. The fourth reason involves a check that does not pass: someone accepted the risk, and that attestation is in effect. Directory sync (SCIM) with `current_value` "Off", `desired_state` "On" and an accepted risk in force is such a case, and its status is `failed_check_accepted_risk`.